**Assistant turns must be recorded intact**

Two consecutive requests say nothing about preserved thinking on Claude Fable 5.1 if the later one replays no reasoning, because no block exists for the Claude API to check. For that reason, a logger that records requests for this diagnosis should not tidy or shorten the assistant's side of the history. Each assistant turn goes into the capture complete, with its `thinking` blocks and the `signature` on each one matching what the API sent back.